**Train is up nicely, held-out hasn't budged. I figured the new Claude prompt just overfit. Anything else to suspect?**

Look at how the train cases were chosen. A healthy train gain beside a flat held-out set is the symptom of a train slice picked from the lowest-scoring baseline cases. Selecting on low scores brings regression to the mean: those cases score higher on a re-run by chance alone, whether or not the prompt got better. Such a slice also steers fixes toward the tail of hard cases instead of the whole population. The remedy for a hillclimb is a random split stratified by `tags[0]`, with baseline train and test means that agree within noise before round 1.